Two hours into a conversation about a payments module, Noor wants to try an alternative design in parallel. She hesitates to split off, assuming the new branch of work would lose the cached context that the long conversation has built up.

The `/fork` command in Claude Code fits this need: it starts a new background session from the current conversation. Claude Code 2.1.257 (September 1, 2026) improved it to keep the original conversation's prompt cache in that new background session.

The improvement came from how the fork is briefed about its worktree, the git working copy it uses. That briefing began arriving as a message instead of as a change to the system prompt. A changed system prompt is one of the likely causes of a prompt-cache miss. On 2.1.257 or later, Noor simply runs `/fork`.